**Q: I'm new to Claude Code and came across a mention of "Invalid `data` in `redacted_thinking` block". What does it mean, and will it kill my session?**

It is a 400 refusal from the API:

```text
API Error: 400 ... Invalid `data` in `redacted_thinking` block
```

An earlier turn in your conversation history carries a `redacted_thinking` block, and the API couldn't accept that block when the request included it.

On Claude Code v2.1.282 or later, it normally won't end your session. Claude Code drops the conversation's earlier thinking from the request and tries again one time, so the work continues and the error isn't shown to you. Versions before v2.1.282 kept the refused block, so on those the same error repeated on every later turn.